Turning ideas into production apps is the purpose that the Claude marketplace listing attaches to fetching code resources out of Figma. Two file types are named as places those resources can come from, Figma Design and Figma Make. The component that does the retrieving is the Figma MCP server, which appears in the marketplace as the Figma connector that a user adds to Claude.